**Q: The example files in the Claude Code repo are handy, but where can I look up every managed setting that's available?**

A: Go to https://code.claude.com/docs/en/settings, which has complete documentation on all available managed settings for Claude Code. The README in the `examples/settings` folder of the anthropics/claude-code repository points readers to that address under its "Full Documentation" heading. The example files in that folder, such as `settings-lax.json` and `settings-strict.json`, serve a different purpose: they are starting points to adjust, primarily intended for organization-wide deployments, and the README warns that they are community-maintained snippets that may be unsupported or incorrect.